**Q: I'm new to tool use. Do I have to turn the user's question into a Wolfram Alpha search string myself, or does the question always get sent exactly as typed?**

Neither. Claude writes the query itself. In the Claude Cookbook recipe "Using the Wolfram Alpha LLM API as a tool with Claude" (April 3, 2024; Anthropic Python SDK, model set to `claude-haiku-5-5`), the `wolfram_alpha` tool declares one required string parameter, `search_query`, and Claude supplies its value when it calls the tool.

The example output shows two different choices. Given "Calculate the square root of 1764.", Claude trimmed the wording:

```json
{
  "search_query": "square root of 1764"
}
```

Given "What is the distance between Earth and Mars?", it passed the whole sentence through unchanged. Your code URL-encodes whatever string Claude chose and sends it to the Wolfram Alpha LLM API.